**A teammate wants `"drop_block"` as our permanent production setting on Claude Fable 5.2. Any downside?**

Yes: dropping blocks can raise output tokens, so treat it as a stopgap. The `prefix_mismatch_behavior` setting governs what happens when a `thinking` block fails the prefix check because the `system` prompt, `tools`, or earlier messages changed.

The default, `"error"`, returns a 400 error. Keep it in production if a mismatch can only mean a bug in your code. The alternative, `"drop_block"`, needs the `thinking-binding-controls-2026-08-01` beta header. It drops the affected blocks, and Claude Fable 5.2 continues without that reasoning. Use it while you fix the edit that causes the mismatch, not as a long-term setting.